A team adding persistent notes to a Claude API agent might look for an Anthropic-run place where those notes are stored and will find none. Every saved file sits in the team's own systems, because the team's application performs the reads and writes itself. Claude 4 and later models send the request for an operation, and application code executes it and reports the outcome. This split of responsibilities is what makes the memory tool a client-side tool.